**`client.Organization.ExternalKeys.Get`, `Update` and `Delete` (Go)**

`Get`, `Update` and `Delete` on `client.Organization.ExternalKeys` operate on one external key at /v1/organizations/external_keys/{external_key_id}. The Anthropic Go SDK (anthropic-sdk-go) maps them to GET, POST and DELETE in that order. `Get` and `Delete` need only a context and the `externalKeyID` string, while `Update` adds an `anthropic.OrganizationExternalKeyUpdateParams` body. `Get` and `Update` return `*anthropic.ExternalKey`, and `Delete` returns `*anthropic.OrganizationExternalKeyDeleteResponse`.

```go
// externalKeyID is a string;
// body is an anthropic.OrganizationExternalKeyUpdateParams
externalKey, err := client.Organization.ExternalKeys.Get(ctx, externalKeyID)
updated, err := client.Organization.ExternalKeys.Update(ctx, externalKeyID, body)
resp, err := client.Organization.ExternalKeys.Delete(ctx, externalKeyID)
```